**Q: Our auditors want to know when something made in Claude Design gets pushed out as a claude.ai artifact. Is that logged anywhere?**

Yes. The Compliance API activity feed (`GET /v1/compliance/activities`) records it as `design_project_artifact_published`, returned as a `DesignProjectArtifactPublished` object. The activity means that a Claude Design project's content was published as a claude.ai artifact, which makes a snapshot of one of the project's files viewable outside the project's own sharing settings.

Use `design_project_id` (for example "design_proj_01HX...") to see which project the content came from. The optional `project_type` tells you whether it was a "project", "template", or "design_system". To pull only these events, filter by type:

```
GET /v1/compliance/activities?activity_types[]=design_project_artifact_published
```